**How the email agent turns a request into a running monitor**

A user of the Claude Agent SDK email-agent demo (anthropics/claude-agent-sdk-demos) can ask to be told immediately when the boss sends an urgent email, and the agent can build that monitor itself. It writes one TypeScript file with the Write tool, placing it under `agent/custom_scripts/listeners/`. The file needs two exports, `config` and `handler`, and once it is written it activates automatically. Such a file is called an event listener, and the agent knows the procedure because the demo appends listener instructions to its system prompt.